`ListResourcesResult` is what an MCP server returns as the result of a `resources/list` request under the Model Context Protocol 2026-07-28 schema. Four fields are required: `resultType`, `ttlMs`, `cacheScope` and `resources`, the last being an array of `Resource` objects. `_meta` and `nextCursor` are optional, and the index signature permits additional keys.

```typescript
interface ListResourcesResult {
  _meta?: ResultMetaObject;
  resultType: string;
  nextCursor?: string;
  ttlMs: number;
  cacheScope: "public" | "private";
  resources: Resource[];
  [key: string]: unknown;
}
```